A logistics assistant built on the Claude API might need to query an internal shipment API, edit a configuration file and search the web. Those three needs point to three tool approaches. Querying the internal API is company-specific work, so it calls for a user-defined client tool. File editing is a standard dev operation, like bash or desktop and browser control, so an Anthropic-schema client tool fits. The web search belongs with web fetch and the code sandbox among the server-executed tools.